Consider a support assistant that attaches the same lengthy product manual to every question it sends to the Claude API. Reprocessing the manual on each call costs both money and time. The API can instead store the processed content and serve it to later requests at a fraction of the standard input price, a fraction that varies by model. This mechanism is called prompt caching, and it suits repeated system prompts and conversation history as well as documents.